`POST /api/v2/query/timeseries` is Datadog's newer time-series query interface, as described by the datadog-api skill in Anthropic's claude-tag-plugins repository. It accepts multiple queries and formulas in one call, with `from` and `to` in milliseconds:

```
{"data":{"type":"timeseries_request","attributes":{"from":<ms>,"to":<ms>,"queries":[{"data_source":"metrics","name":"a","query":"avg:..."}],"formulas":[{"formula":"a"}]}}}
```

Each query needs a `name` that the `formulas[]` array references, and `{"formula":"<name>"}` acts as a passthrough. The v1 alternative, `GET /api/v1/query`, takes a `query` plus `from` and `to` in unix seconds.